**How to trace a Claude Tag setting to its origin with Terraform**

A settings level is a place that a Claude Tag setting's value can come from, such as a Slack workspace or a channel. The `anthropic_beta_claude_tag_slack_workspace` resource in the Anthropic Terraform provider exposes read-only attributes that show which level supplied a value.

1. Confirm which workspace the resource describes. The read-only `slack` attribute contains `workspace_id`, which is Slack's own identifier for the workspace. It starts with `T`, as in `T0123ABCD`, and it differs from the resource's `id`, which starts with `slws_`.

2. Open `sources`. This read-only attribute has an entry for each of `enabled`, `environment_id`, `guest_policy`, `instructions`, `model` and `reply_mode`, and each entry reports the settings level that the value comes from.

3. To learn why Claude is on or off, look inside `sources.enabled`. The levels it can report are its six nested attributes: `slack_workspace`, `slack_channel`, `slack_parent_channel`, `slack_grid_channel`, `slack_default` and `default`.

4. Treat `sources.instructions` as a list, because several levels can contribute text. It names every contributing level, broadest first, in the order their text is joined. An empty list means that no level contributes any text.

5. For the reply mode, which is how Claude takes part in a channel, check `sources.reply_mode`. It is the channel when the channel stores a mode. With `include_inherited=true` and no stored mode, it is `default`.